Three rows and two colliding: that is how a work order with two entries on one shift and a third on another should be described. Take WO-88201, with 509 and 480 good on the 07:00 shift and 95 on the 23:00 shift; only the two 07:00 rows clash at the grain of work order, shift and production day. Stating both the total rows for the key and the colliding rows, taken from the query, is what the data-consolidate skill in Claude for Manufacturing asks of Claude for a Class 8 duplicate key.